A bakery owner planned one wage figure for the month, then covered extra shifts and paid a freelance decorator. She wants to know whether the wage expense in her books reflects what really went out.

The month-end-prep skill in Anthropic's small-business plugin checks this in its Step 5a, using Gusto or QuickBooks Payroll. From either one it takes payroll actually run: gross pay, employer taxes, net pay and contractor payments, each as a month total. Step 5a then reconciles the ledger's payroll expense against what was paid rather than what was planned. The totals appear on the close packet's `Payroll` sheet beside the ledger's figure, with the delta. The skill's rule is "Totals only; no per-person data enters the packet." Without a payroll connector, Step 5a is skipped and the packet has no Payroll sheet.